**Q: A colleague told me the campaign-plan skill wants you to settle on the objective before you think about channels or anything else. Is that how it works?**

A: Your colleague has it right. The campaign-plan skill in Anthropic's Marketing plugin says every campaign should be built on a five-part framework: Objective, Audience, Message, Channel, and Measure. Its instruction for the first part is to "Define what success looks like before planning anything else."

According to the skill, good objectives are SMART, which stands for Specific, Measurable, Achievable, Relevant, and Time-bound. Its example reads: "Generate 200 marketing qualified leads from mid-market SaaS companies in North America within 6 weeks of campaign launch."